**My Go code only sees one page, but my teammate's Python loop gets everything. Why?**

*We're both listing Claude Managed Agents sessions with the Anthropic SDK.*

The SDKs expose automatic paging differently. Every Anthropic SDK has an auto-paginating iterator for Managed Agents (beta) list endpoints, which follows the `next_page` cursor and fetches further pages for you. In Python and TypeScript, you get it by iterating the list result directly. In Python, with an SDK `client`:

```python
for session in client.beta.sessions.list():
    print(session)
```

The other SDKs, Go included, expose the iterator through a separate method. Iterating the plain result of `client.Beta.Sessions.List` in Go returns only one page. Use the SDK's auto-paginating method, or pass `next_page` back as `page` yourself.